A company builds an internal lunch-ordering tool with Claude account login. The developer notices that the approval screen never asks which organization the person belongs to, and worries that outsiders can't be kept out.

The missing picker is normal for signing in with Claude (in beta). When a request holds only the sign-in scopes (`openid`, `email`, `profile`, `offline_access`) and has no `connection_type`, it needs no organization, so the approval page offers none to select. Every other request, a Linked billing request for example, requires one of the person's Claude organizations.

Restricting access is a separate control. The app's **Who can link** setting can still limit sign-in to members of the developer's organization. The lunch tool keeps its simple request, such as a `scope` of `openid email`, and uses **Who can link** to admit only those members.